**Q: I've built plenty of scheduling apps. In the reminder project from Claude Academy's "Claude with Google Cloud's Vertex AI" course, where does the date arithmetic happen, in the model or somewhere else?**

It happens in a custom tool called "add duration to date time." That tool handles the math of adding time periods to dates. For a question such as "what date is 379 days from January 13th, 1973," the project doesn't rely on Claude to calculate the answer; a reliable tool computes it accurately. The course's reasoning, stated for Claude generally with no model version specified, is that Claude doesn't always handle time-based addition well, especially many days into the future.